**Three ways out of a Python callback handler before it touches the code**

To confirm that a Sign in with Claude (beta) redirect answers your own request, a Python back end passes three gates in a fixed order, and any failure raises before `params["code"]` is read. Below, `params` is the callback's query parameters and `stored` is the browser session's saved values:

```python
if not secrets.compare_digest(
    params.get("state", "").encode(), stored["state"].encode()
):
    raise ValueError("state does not match")
if params.get("iss") != "https://identity.anthropic.com/users":
    raise ValueError("iss does not match")
if "error" in params:
    raise PermissionError(params["error"])
code = params["code"]
```

The gates are `state`, `iss` and `error`, and the first one uses `secrets.compare_digest` on encoded strings.